**Q: If we hook our Atlassian Cloud site up to Claude Tag, what can Claude actually do there? Do I need separate logins for Jira and Confluence?**

One credential is enough. When you connect Atlassian Cloud to Claude Tag, a single credential covers both Jira and Confluence, provided they're on the same Atlassian site.

The abilities differ by product. In Confluence, Claude can read and search pages. In Jira, Claude can read issues, comment on them, and update them. These abilities are available in any channel where the connector is on. In such a channel, a teammate could have Claude search Confluence for a design page and then add a comment to the related Jira issue, with both calls using the same credential.